**A bare percentage in an eval report**

A report says that prompt B scored 84% and prompt A scored 82%, each from one trial of a Claude API eval. These are point estimates with no error bars, and if repeated runs vary by more than two points, the gap means nothing. The remedy is support for reps, meaning repeated trials, in the eval runner, along with an interval attached to every figure that gets reported.